Leaving an interrupted session alone can cost a workflow run its remaining time in Claude Managed Agents (beta). Once a client sends `user.interrupt`, a dynamic workflow run may be paused or may still be working, and the run's events do not always tell the two apart. If it is paused, its lifetime may keep elapsing while nothing gets done. A run that reaches the end of its lifetime this way can finish with `timeout_error`.